**New to this. Where in the Claude Console do I add my own encryption key? I can't find any such section.**

The feature is called customer-managed encryption keys (CMEK), and on Claude Platform its settings live on the Data retention page of the Claude Console, in a section titled **Encryption keys**. The direct address is `https://platform.claude.com/data-controls/retention#encryption-keys`.

When the page loads without that section, look at the dropdown menu at the top and choose **Organization**. That same dropdown is where you later pick a workspace to attach the key to.

Before adding a Google Cloud KMS key there, confirm that CMEK is turned on for your organization and that you're an Organization Admin.